A small team building a language-learning mobile app deploys from GitHub Actions and wants its workflows to reach Claude using the identity tokens that GitHub Actions issues. One setup step is to tell the Claude organization about GitHub Actions as an identity provider.

Workload Identity Federation (WIF) on Claude Platform calls that registration a federation issuer. A developer holding an `org:admin` OAuth token creates it through the Admin API with the Python SDK:

```python
client = anthropic.Anthropic()

issuer = client.organization.federation.issuers.create(
    name="github-actions",
    issuer_url="https://token.actions.githubusercontent.com",
    jwks={"type": "discovery"},
)
```

The `jwks` value selects discovery, the option for a provider that serves `/.well-known/openid-configuration` at its issuer URL. The returned `issuer.id` starts with `fdis_`. A federation rule then uses that ID to bind the issuer to a service account, the non-human identity that the tokens act as.